Dmitri is setting up two MCP connectors for a newsroom with a mix of Macs and Windows PCs. One runs as a local program, and the other is a remote server whose headers come from a script. He needs to know which settings can differ by operating system.

In Claude Desktop on 3P, `platformOverrides` in a `managedMcpServers` entry holds per-system replacements under `win32`, `darwin` and `linux`, and the allowed settings depend on the kind of entry. A local (`stdio`) entry can repeat `command`, `args`, `env`, `envHelper` and `envHelperArgs`. A remote or web search entry can repeat `headersHelper` and `headersHelperArgs`.

For the remote connector, Dmitri sets `headersHelper` under `platformOverrides` only because the entry itself sets it too:

```json
"headersHelper": "C:\\Tools\\headers.cmd",
"platformOverrides": {
  "darwin": { "headersHelper": "/opt/tools/headers.sh" }
}
```